After a long afternoon of debugging in Claude Code, a site reliability engineer wants a check to repeat on its own while he does other things. The easiest place to set it up seems to be the session already open.

That choice is costly. A `/loop` fires as a full turn in the session where it was set up, and it carries that whole conversation with it every time, even though nobody is typing. If more than an hour has passed since the last turn, it is also a cache miss: the prompt cache, which makes resending an unchanged conversation cheap, has expired, and the conversation is processed again.

Lydia Hallie's article "Maximizing the value of your Claude Code sessions" recommends starting a fresh session in another terminal and running the loop from there, so the afternoon's debugging history is not sent with each firing.